# Decision guide: start fresh, revise or update a Claude spreadsheet?

Work on a finance spreadsheet with Claude falls into a few situations, and each calls for a different request.

**No dashboard exists yet.** Provide the underlying data. For organizing business finances, the required input is a spreadsheet or CSV file of invoices. There are two ways to attach it: click the (+) in the chat bar and browse to the file, or drag and drop it into the chat box.

**The dashboard exists but needs something more.** Continue the conversation. Claude can add calculations, additional tabs or new features to what it built, so starting over is unnecessary. A freelancer chasing late payments might ask for a column counting the days since each invoice, which makes old pending payments easy to spot.

**The design is fine but new invoices have come in.** Upload the new invoice records along with the existing dashboard file, and ask Claude to add the data and update figures such as monthly totals. Claude brings in the latest data while preserving the formatting and features already in place.

**The records aren't invoices.** Claude also creates spreadsheet files for other records, such as expenses or project tracking, with features that suit the specific situation.

| Situation | What to give Claude |
|---|---|
| First dashboard | Invoice spreadsheet or CSV file, plus a request |
| Extra column, tab or calculation | A follow-up prompt |
| New invoices | New records and the existing dashboard file |
| Expenses or projects | Those records and a description of what is needed |